A startup's general counsel reads a patent memo and needs to know where each patent came from and whether any gap was papered over with a guess. The fto-triage skill, a freedom-to-operate first look in the ip-legal plugin of Anthropic's claude-for-legal repository, addresses this with the rule "Do not supplement silently."

If a search surfaced a patent, Claude is told to attribute the result to the search. If the user mentioned it, Claude says so. The skill forbids inventing a patent number, filling in a claim element that the file doesn't support, or imagining an expiration date.

Missing fee data gets a fixed label. When maintenance fee status is unavailable, Claude writes: "maintenance fee status not verified from search result — confirm in PAIR before relying on in-force status." PAIR is a USPTO system in which that status can be checked.